**Reading the `gpg` output for the offline Claude Desktop `.deb`**

`gpg` reports whether the offline Linux package of Claude Desktop on third-party (3P) carries Anthropic's signature. After importing Anthropic's `key.asc`, run:

```bash
gpg --assert-signer 31DDDE24DDFAB679F42D7BD2BAA929FF1A7ECACE \
  --verify claude-desktop-offline.deb.asc claude-desktop-offline.deb
```

Go on only if both of these lines appear:

```text
gpg: Good signature from "Anthropic Claude Code Release Signing <security@anthropic.com>" [unknown]
gpg: asserted signer '31DDDE24DDFAB679F42D7BD2BAA929FF1A7ECACE'
```

`gpg` also warns that the key isn't certified with a trusted signature, which you can ignore. Stop if it says that the key is revoked or expired.